# Questions admins ask after launching Claude Tag

Claude Tag is Claude working in a team's Slack channels, offered on Team and Enterprise plans. Unless another address is given, the settings below are on the Claude Tag admin page at `claude.ai/admin-settings/claude-tag`.

**How do I change the model Claude replies with?**
It depends on how far the change should reach. **Model** at the top of the page changes the default everywhere. To change a single workspace or channel, use **Model** on that workspace's or channel's page.

**Can Claude follow standing instructions without anyone repeating them?**
Yes. Instructions meant for every channel go in **Slack instructions** on the **Slack** page, which is the first entry on the **Channels** tab under **Claude's access**. Instructions meant for one channel only go in **Channel instructions** on that channel's page.

**Where do I see the skills and plugins Claude has?**
Open the **Skills and plugins** tab under **Claude's access**. It holds the skills and plugins Claude uses anywhere in Slack.

**We need a different monthly spend limit. Where is it?**
The limit, which caps how much of the organization's usage balance Claude Tag can use each month, is changed at `claude.ai/admin-settings/usage/claude-tag`.

**How do I turn Claude Tag off, and will direct messages keep working?**
Use the **Enable Claude Tag in Slack** switch at the top of the page. Direct messages won't keep working, because the switch turns them off along with Claude Tag.